**Can people on our Slack get Claude to work with our GitHub code, and can I control which repos it sees without clicking through a UI?**

Yes to both. Repository access comes from a Claude Tag Bundle, which you attach in Slack. A Bundle can give Claude access to GitHub repositories, and that access applies wherever the Bundle is attached.

For programmatic control there is the Claude Tag API, a beta for Claude Enterprise organizations only. It lets your own systems read a Bundle's repositories and replace them. You can therefore set up each team's repositories from your own tooling, and Claude can then work with that team's code from Slack.